Invalid Unicode in replacement text can trigger an error while Python saves the edited content, and a failure during that save leaves the file empty. Applications that run `str_replace` for the Claude API's text editor tool (`str_replace_based_edit_tool`) avoid this by having each invalid character written as `?` so the write completes. The setting that does it is `errors="replace"`, passed when the file is opened for writing as UTF-8:

```python
with open(file_path, "w", encoding="utf-8", errors="replace") as f:
    f.write(new_content)
```